**Repeating a plugin eval case and choosing its model**

Each case in a Claude Code plugin eval (v2.1.269 or later) is attempted three times per arm unless told otherwise, where the arms are the with-plugin and no-plugin sides of the comparison. Any count from 1 to 50 can be stored in the case's `runs` field, and passing `--runs` to `claude plugin eval` replaces that stored value. The agent being tested uses whatever model its child session defaults to. Pinning a particular one for a case is the job of the `model` field, which the `--model` flag overrides.